**Q: I searched Anthropic's EFS eligibility list and the company we want to onboard on Bedrock isn't there. Who do I talk to, and did I even check it the right way?**

Ask your Anthropic account team; they are the contact when an end customer is missing from the list.

As for the method, a platform offering Enterprise Frontier Safeguards (EFS) through Amazon Bedrock confirms eligibility by downloading Anthropic's newest eligibility list to its own systems and looking for the end customer in that copy. The same account team has a script for this check, so request it if you did the search some other way.